**Q: This worked for months with a hardcoded ID. When can it start returning 404?**

```python
client = anthropic.Anthropic()

channel = client.beta.organization.claude_tag.slack_channels.retrieve(
    "slch_011CZkZmRt4vNq8sHbYw2KdX"
)
```

That Python SDK call fails with `404` once the ID changes, and in the Claude Tag API (beta, Claude Enterprise only) just two events change a `slch_` or `slws_` ID. One is removal: the channel or workspace is removed and then set up again. The other is replacement: someone sets a channel up again in claude.ai while read-only mode is off, which can swap out its record. Key your records by Slack's own workspace and channel IDs, so you can filter List Slack Channels by `slack_workspace_id` and `slack_channel_id` to find the current ID.